**Q: Why does the `package.json` in the copilot-kit-ag-ui quickstart force a specific `rxjs` version? It looked like clutter and I nearly deleted it.**

A: It has a job. The copilot-kit-ag-ui quickstart in anthropics/claude-quickstarts pins one `rxjs` version through `overrides` in `package.json` so that the whole workspace shares a single copy of the library.

Two parts of the app depend on that: the AG-UI client and the CopilotKit runtime exchange RxJS observables with each other. If two copies of `rxjs` end up in the dependency tree, `instanceof` checks can break. If you see `instanceof` errors mentioning Observable, the project's fix is to reinstall from the workspace root so the pin applies.